**Get Bundle Target with curl**

Get Bundle Target, a beta Claude Tag endpoint of the Claude API, can be called from curl with the Bundle's identifier in `$BUNDLE_ID` and the Bundle Target's identifier in `$TARGET_ID`. The API key is passed as a Bearer token in the `Authorization` header, next to the version and beta headers.

```bash
curl https://api.anthropic.com/v1/organizations/claude_tag/bundles/$BUNDLE_ID/targets/$TARGET_ID \
    -H 'anthropic-version: 2026-10-21' \
    -H 'anthropic-beta: experimental-claude-tag-2026-10-21' \
    -H "Authorization: Bearer $ANTHROPIC_API_KEY"
```